Skip the audience registration in your Microsoft Entra tenant, and an Azure workload never receives the token it needs to exchange for Claude API access. Entra requires the requested audience to exist as an app registration with a service principal. A request made to the Entra token endpoint then fails with `AADSTS500011`, while one made to a managed identity endpoint fails with `AADSTS50001`, a code one digit shorter. Each is the "resource not found in tenant" error.